**Q: Reviewing my Go agent loop for Claude: I send `Tools` on the first request only, and I post each tool result as a separate user message. Anything to fix?**

Change both. A tool-calling loop with the Anthropic Go SDK passes `Messages` and `Tools` on every iteration, and it groups all results from one response into a single user message. The loop ends when a response yields no tool results:

```go
for {
	message, err := client.Messages.New(context.TODO(), anthropic.MessageNewParams{
		Model:     anthropic.ModelClaudeOpus5_6,
		MaxTokens: 1024,
		Messages:  messages,
		Tools:     tools,
	})
	if err != nil {
		panic(err)
	}

	messages = append(messages, message.ToParam())
	toolResults := []anthropic.ContentBlockParamUnion{}

	// run each anthropic.ToolUseBlock and append its result to toolResults

	if len(toolResults) == 0 {
		break
	}
	messages = append(messages, anthropic.NewUserMessage(toolResults...))
}
```

Create `toolResults` inside the loop so that each pass starts empty.